# Troubleshooting: model errors on the Claude API after November 30, 2026

**Symptom: every call to Claude Sonnet 4.5 fails.**
Claude Sonnet 4.5 was retired on the Claude API on November 30, 2026. Both of its identifiers, `claude-sonnet-4-5-20250929` and `claude-sonnet-4-5`, now produce an error for all requests there, so retrying or swapping one ID for the other does not help. Upgrade to Claude Sonnet 5.5, the recommended replacement.

**Symptom: calls to Claude Opus 4.8 fail, but only some of them.**
Look for `speed: "fast"` in the failing requests. That setting asks for fast mode, which was removed for Claude Opus 4.8 on the same date. A request to `claude-opus-4-8` that carries it returns an error, while the model is still available. There are two fixes:

- Keep Claude Opus 4.8 and delete `speed` from requests to it.
- Keep `speed: "fast"` and migrate to Claude Opus 5.5.

**Check: fast mode traffic that names another model but can fall back.**
An application may reach Claude Opus 4.8 as a fallback model, either through server-side fallback or through the SDK middleware. In that case, inspect the fallback entry for Claude Opus 4.8 and review what it sets for `speed`, since the model no longer offers fast mode.

**Check: code that still uses Claude Opus 4.5.**
Claude Opus 4.5 (`claude-opus-4-5-20251101` and `claude-opus-4-5`) was deprecated on November 23, 2026, and its retirement on the Claude API is scheduled for January 22, 2027. Plan the move to Claude Opus 5.5 before that day.

The retirement dates above are for the Claude API. Check the dates separately for any other platform that serves these models.